The file `skills/meeting-sdk/references/macos.md`, titled "Meeting SDK (macOS) Pointers", belongs to the Zoom plugin, a Claude plugin for planning, building and debugging Zoom integrations. It lives under `partner-built/zoom-plugin` in Anthropic's `knowledge-work-plugins` GitHub repository. The file describes itself as a "Stable pointer for macOS Meeting SDK questions." Its "Start here" entry names one destination, `../macos/SKILL.md`. The rest of the file is brief: a list of common question patterns and three lines of practical guidance.